**Q: I'm assuming that if Claude's browser tools can hold a key down, I don't have to learn a second way of naming keys. Same names as a normal keypress, right?**

Yes. In the Claude Messages API, the browser toolset's `hold_key` action uses the same key names as the browser `key` action, along with the same "+" syntax for chords. A chord is a combination of modifiers and a key, such as "ctrl+a" or "cmd+shift+p", and names like "Return", "Tab", "Escape" and "BackSpace" carry over. What sets `hold_key` apart is timing: it presses the key or chord, keeps it down for a given duration, and then releases it. Its input type is `BrowserHoldKeyInput`.